**How far one scroll goes**

Three scroll-wheel notches is the default distance for the `scroll` action in the browser toolset of the Claude Messages API. A different distance can be requested anywhere in the range of 1 to 10 notches, and nothing outside that range is allowed. This input scrolls up by a single notch:

```json
{
  "scroll_direction": "up",
  "target": { "type": "coordinate", "x": 200, "y": 150 },
  "scroll_amount": 1
}
```

The optional field that sets the count is `scroll_amount`.